**Nearly all my agent's input is tool results. Once they're cached they're cheap, so I should see a huge saving, yes?**

That depends on how many later requests re-read them. A tool result is first written to the prompt cache, and the saving comes from subsequent reads. If the session ends soon after, there are few reads to benefit from.

Anthropic saw this with Claude Haiku 5.5 on Claude Managed Agents. Its test sessions had a median of 4 requests, and most input tokens arrived as tool results on the second or third request, so they were read from the cache only once or twice. The caching factor, meaning uncached token cost divided by cached token cost, was a low 1.7 in both the October 7 and October 8, 2026 runs.